Project separation is the tool for restricting access to resources on Claude Models on Google Cloud (Anthropic managed). Workspaces that share a Google Cloud project keep their resources apart, yet they place no limit on who can read, use, or manage them. Resources that certain people or services must not reach go in a different project. Every project has its own Anthropic organization, which means the account setup has to be repeated for each one, beginning at step 2, enabling the services.